A zero in a grading event from Claude Managed Agents (beta) refers to the first pass, not to an absence of passes. Outcomes, which are rubric-graded tasks, count their rounds from 0. An artifact accepted on the grader's first look produces an event like this excerpt:

```json
{
  "type": "span.outcome_evaluation_end",
  "outcome_id": "outc_01a...",
  "result": "satisfied",
  "iteration": 0
}
```

The number appears when scoring begins, on `span.outcome_evaluation_start`, and again when it finishes, on `span.outcome_evaluation_end`. Its field name is `iteration`.